A travel booking site's developer is packaging itinerary rules for Claude as an Agent Skill, a folder of instructions led by `SKILL.md`. For the summary at the top, he pasted three pages of product notes wrapped in `<summary>` tags from an older prompt. His fallback idea is to leave the summary blank.

Neither version meets the rules. That summary is the `description` field in the YAML frontmatter of `SKILL.md`, and it has three constraints: a maximum of 1,024 characters, a non-empty value, and no XML tags. He strips the tags and cuts the text down:

```yaml
description: Builds day-by-day travel itineraries from flight and hotel bookings. Use when a user asks for a trip schedule.
```

The detailed notes move into the body of `SKILL.md`, which Claude reads only once the Skill becomes relevant.